A weather-data company runs its forecast-briefing agent on Claude Models on Google Cloud (Google managed) and keeps a second deployment on Microsoft Foundry (hosted on Anthropic). The developer wants Claude to wind down long runs with a summary, and hopes one model table will serve both.

One table works. Task budgets, an advisory token allowance for the agentic loop, are in beta on the Messages API with the header `task-budgets-2026-03-13`. Google Cloud (Anthropic managed and Google managed) and Microsoft Foundry (hosted on Anthropic) share the same supported models: Claude Fable 5.2, Claude Fable 5.1, Claude Fable 5, Claude Mythos 5.2, Claude Mythos 5.1, Claude Mythos 5, Claude Opus 5.6, Claude Opus 5.5, Claude Opus 5, Claude Opus 4.8, Claude Opus 4.7, Claude Sonnet 5.6, Claude Sonnet 5.5 and Claude Haiku 5.5. Foundry hosted on Azure has a narrower list.